An HTTP 409 carrying `{ok:false,error:"busy"}` means the Agent Battle bot was already running an action, because the mineflayer bot executes just one at a time and rejects concurrent calls. Other outcomes are read from the `ok` field: `{"ok":true,...}` for success, `{"ok":false,"error":"reason"}` for failure. All of these are replies to a body of the form `{"name": "...", "args": {...}}` sent to the bot server's `POST /action` endpoint.